Priya teaches a digital skills class at a public library, and she is preparing a handout on looking for work with Claude. Before recommending an add-on to her learners, she wants to write down exactly which actions it gives Claude.

The Indeed integration's listing in the Claude marketplace answers this under the heading "Tools," meaning the named functions that the integration provides. There are two:

```
search_jobs
get_job_details
```

The names line up with the listing's description, which says the integration can search and retrieve job listings and access detailed job descriptions and requirements. For her handout, Priya can state that Indeed for Claude provides two tools, `search_jobs` and `get_job_details`, and that learners add it with the "Add to Claude" link at https://claude.com/marketplace/plugins/indeed.